**Configuring Claude API tracing from a deployment's environment (Java)**

A team may prefer to set OpenTelemetry tracing options through environment variables in its deployment, so that the Java code stays unchanged between environments. With the Anthropic Java SDK, this works under one condition on how the client is constructed. Environment variables are read at all only if the client was built with `fromEnv()`. When the builder is used for other settings, that step belongs in the chain:

```java
var client = AnthropicOkHttpClient.builder()
    .fromEnv()
    .build();
```

The SDK's OpenTelemetry system properties, for example `anthropic.openTelemetryTracesContentMode`, outrank the variables.